Three things bother a high school chemistry teacher: students ask AI before attempting a problem, lab partners talk less than they used to, and AI-generated examples of scientists all look alike. The Claude Academy course AI Fluency for K-12 Educators has a name for each worry. Dependency is the concern that reliance on AI replaces thinking students need to do themselves. De-socialization is the concern that AI displaces human interaction, collaboration or relationship-building. Bias is the concern that AI reinforces narrow perspectives, stereotypes or existing inequities. These are three of the six tensions in the course's ethics lesson. The exercise asks her to choose the one or two that feel most important or unresolved, note why they matter in her context, and turn them into commitments.